**Placing two speakers on a custom background in Zoom**

Showing a host on the left and a guest on the right, both without their real backgrounds, takes two steps in the Zoom Apps SDK Layers API. First, the app renders a backdrop on a canvas and passes the ImageData from `getImageData()` to `zoomSdk.drawImage` at zIndex 0. Second, it calls `zoomSdk.drawParticipant` once per speaker with that person's `participantUUID`, coordinates, dimensions, `zIndex: 1` and `cutout: 'person'`. The Zoom plugin's Layers API reference demonstrates this as its two-person podcast layout.

```javascript
await zoomSdk.drawImage({ imageData, x: 0, y: 0, zIndex: 0 });

// Guest (right)
await zoomSdk.drawParticipant({
  participantUUID: guestUUID,
  x: 660, y: 100, width: 580, height: 500,
  zIndex: 1, cutout: 'person'
});
```